SigV4 is the signing method that the Anthropic CLI (`ant` 1.42.0 or later, newer for `ant apply`) uses for requests to the Claude Platform on AWS gateway. It signs with whatever the AWS default credential chain finds, which can be `AWS_PROFILE`, SSO, environment keys or a role. An API key generated in the AWS Console is the alternative. Supply that key in the `ANTHROPIC_AWS_API_KEY` variable, or pipe it to the `--aws-api-key-stdin` flag.

```sh
export ANTHROPIC_AWS_API_KEY="<key from the AWS Console>"
```